**Q: I'm new to the Zoom Video SDK and keep running into "helpers" and "pipes." I assumed the video helper is how I'd get other participants' video. Have I got that right?**

That mixes up the two. According to the Video SDK for Linux guide in the partner-built Zoom plugin (anthropics/knowledge-work-plugins), helpers control your own streams and pipes receive the streams of other users. Calling `videoHelper->startVideo()` starts your camera. To see someone else, you take that user's object and subscribe to the pipe it exposes: `user->GetVideoPipe()->subscribe()` receives their video.

```cpp
// Helper: your own camera
IZoomVideoSDKVideoHelper* video = video_sdk_obj->getVideoHelper();
video->startVideo();

// Pipe: another user's video
IZoomVideoSDKRawDataPipe* pipe = user->GetVideoPipe();
pipe->subscribe(ZoomVideoSDKResolution_720P, videoDelegate);
```